The scientific-problem-selection skill in Anthropic's bio-research plugin (anthropics/knowledge-work-plugins on GitHub) tells Claude to open by presenting three entry points. The first is to pitch an idea for a new project and work it up together. The second is to share a problem in a current project and troubleshoot it together. The third is to ask a strategic question and navigate the decision tree together. The skill explains this choice by saying that the conversational entry "meets scientists where they are and establishes a collaborative tone."